Pushing a commit or moving a tag is enough to publish new plugin versions to Claude Desktop on 3P when the git marketplace is unpinned and follows a branch or tag. If the marketplace is pinned to an exact commit, devices stay on that version until the administrator changes the pin to the new commit SHA and deploys the configuration. The key that holds this pin in a git marketplace entry is `ref`.